Marek works as a contractor on several projects. One client handed him a JSON file describing their MCP (Model Context Protocol) servers, and he wants Claude Code to load them when he launches it for that client's work.

The CLI flag `--mcp-config` does this. It loads MCP servers from JSON, and he points it at the file:

```bash
claude --mcp-config ./mcp.json
```

The flag accepts JSON strings as well as files, so a script can pass the configuration inline. It also takes several values separated by spaces. If Marek keeps his own servers in a second file, he lists both:

```bash
claude --mcp-config ./mcp.json ./my-servers.json
```

Claude Code then loads the servers from each of the values he gave.